**Worked Example: One Deal Through Steps 4 to 6 of the Funding Digest**

Suppose a hypothetical company, Example Robotics Corp., closes a $150M round during the period covered by a digest. The funding-digest skill in S&P Global's partner-built plugin (anthropics/financial-services repository), which turns Capital IQ funding data into a single slide, would have Claude handle it as follows.

Step 4 applies first, because a large round counts as a significant deal, as does a notable valuation shift. Claude is told to include the company in a call to `get_company_summary_from_identifiers(identifiers=[notable_companies])`, whose brief description adds context to the slide's narrative.

In Step 5 the round is flagged "Notable" since $150M meets the skill's threshold of $100M or more. A smaller round could still qualify as a down round (pricing trend = down), a new unicorn (post-money valuation crossing $1B), a valuation jump (post-money at least 2x the last known valuation), a repeat raise by the same company within 6 months, or a deal with an unusually large investor syndicate.

As a notable deal, the company gets a logo in Step 6, as would any company in the key takeaways. The local `fetchLogo` function begins with the `simple-icons` npm package:

```javascript
const icon = findSimpleIcon(companyName);
if (icon) {
    await simpleIconToPng(icon, outPath);
    return { path: outPath, source: 'simple-icons' };
}
```

Inside `findSimpleIcon`, package exports whose keys begin with `si` are checked for a case-insensitive exact `title` match on "Example Robotics Corp." Failing that, the suffix is removed:

```javascript
const stripped = companyName.replace(/\s*(AI|Inc\.?|Corp\.?|Ltd\.?)$/i, '').trim();
```

A second pass searches for "Example Robotics". If that also misses, the function returns `null`, and `fetchLogo` generates an initial-based logo with `sharp`, reporting the source `'initial-fallback'`.